**Letting users check an answer from Claude for themselves**

Users have more reason to trust an answer when they can see where it came from and follow the path to its conclusions. An application built on Claude with Google Cloud's Vertex AI can offer that by putting the supporting evidence on screen, with inline links to the original pages and highlighted cited text. That evidence comes from the citations returned by Claude's built-in web search tool, and displaying them is what lets people verify Claude's sources.